**Contextual retrieval**

Contextual retrieval is a technique for improving the accuracy of retrieval-augmented generation (RAG). It adds context to chunks before they are embedded, and it uses prompt caching, the Claude API feature that caches and reuses prompt context. The Claude Cookbook shows it in "Enhancing RAG with contextual retrieval" (September 2024). An earlier recipe, "Retrieval augmented generation" (July 2024), builds and optimizes RAG systems with Claude using summary indexing and reranking.